A property manager approves an agent's actions from a phone notification, and the answer can take a while to come back. The TypeScript developer has been blocking risky browser steps with a flag checked inside the driver and wants something cleaner.

The browser toolset in the Claude SDKs (beta) takes a `confirm` callable that the SDK calls before each call runs. In TypeScript it can be asynchronous, so it can await the manager's reply. Resolving to `true` runs the call, and `false` refuses it.

```typescript
import type { BetaConfirmContext } from "@anthropic-ai/sdk/helpers/beta/toolsets";

const confirm = async (ctx: BetaConfirmContext): Promise<boolean> => {
  if (ctx.member !== "file_upload") return true;
  return askUser(describe(ctx)); // both functions belong to the app
};
```

`describe()` should show the member, page URL and input, with characters outside printable ASCII escaped. The Python equivalent has the type `Callable[[BetaConfirmContext], bool]` and returns `True` or `False`.